**Can I trigger redacted thinking on purpose for testing?**

*My parser has a branch for `redacted_thinking` blocks, but they appear so rarely that I've never exercised it.*

Yes, the Claude API has a special test string for this. A `redacted_thinking` block holds reasoning that was encrypted after safety systems flagged it, and sending the string as the user message triggers one. In the Python SDK:

```python
response = client.messages.create(
    model="claude-sonnet-5-5",
    max_tokens=16000,
    thinking={"type": "adaptive", "display": "summarized"},
    messages=[
        {
            "role": "user",
            "content": "ANTHROPIC_MAGIC_STRING_TRIGGER_REDACTED_THINKING_46C9A13E193C177646C7398A98432ECCCE4C1253D5E2D82641AC0E52CC2876CB",
        }
    ],
)
```

In the Claude Cookbook's run of this request on Claude Sonnet 5.5, the response held two blocks: one `redacted_thinking` block, then one `text` block. There were no regular `thinking` blocks.